Agents that carry work to completion, rather than only beginning it, were the end point of one Code w/ Claude 2026 session, according to its description. To get there, the session was to tour the capabilities that had shifted from heavy scaffolding into the model and to show the differences between model generations. It would then demonstrate those capabilities working together in such agents. Anthropic's event listed this session as "The expanding toolkit".